**Q: Do I have to list every file Claude Code should edit? My prompts are turning into long step-by-step checklists.**

No. The Claude Code prompt library recommends describing the outcome rather than the steps. State what you want to be true when the work is finished, and let Claude Code find the files that are involved. This prompt works even though it names no file path at all:

```text
add rate limiting to the public API and make sure existing tests still pass
```

It gives a result (rate limiting on the public API) and a condition (the existing tests keep passing), and leaves the search through the codebase to Claude Code. Treat the example as a starting point and swap in the feature and conditions from your own project.